Claude asks a music mastering app for two things in a single response: master an album, which takes minutes, and look up the track list, which is instant. The developer doesn't want the track list stuck behind the mastering job.

With async tools on the Claude API, the app makes the mastering call async by sending a running result as that call's first result. A running result is a `tool_result` block with `"status": "running"`. The lookup gets its normal answer in the same `user` message:

```json
{
  "role": "user",
  "content": [
    {
      "type": "tool_result",
      "tool_use_id": "toolu_01",
      "content": "Started job 12. Mastering is still running.",
      "status": "running"
    },
    { "type": "tool_result", "tool_use_id": "toolu_03", "content": "10 tracks found." }
  ]
}
```

Only a call to a custom tool can be async. The model has to support async tools, and the request's `tools` must include the wait tool (`"type": "wait_20261101"`).